**It was a minor leak. Can we unarchive our "This is a beta tunnel" MCP tunnel once things calm down?**

*I assumed archiving works like a pause button.*

It doesn't. Archiving an MCP tunnel is permanent, and for a research preview tunnel in claude.ai with the banner "This is a beta tunnel", the response to any leak includes it, whatever the size of the leak. Work in this order:

1. Revoke the Tunnels API keys.
2. Remove the connectors that point at the tunnel.
3. Archive the tunnel.
4. Notify your Anthropic account team.

Steps 1 through 3 belong to an Owner, meaning someone with the Owner or Primary Owner role. Together the steps cut off the tunnel's access.